**Why does my `error` event branch never run with the Anthropic SDK?**

*I read that the Claude Messages API can send `event: error` mid-stream, so I added a check for that event type in my loop. I'm streaming through the SDK, and the branch never fires. What am I missing?*

The SDK intercepts it. On the wire, the Claude API can place an `error` server-sent event in the stream, such as an `overloaded_error` under heavy usage. With an Anthropic SDK, though, that event is never handed to your application. The SDK terminates the stream, and whatever code is reading from it gets an error. Move your handling from the event-type check to error handling around the code that consumes the stream. Matching on the `error` event is for direct integrations that parse the events themselves.